Fund information in Claude is covered by two connector tools, `get_etf_data` for ETFs and `get_mutual_fund_data` for mutual funds, with `get_reference_data` as the reference tool beside them. The same connector also lists `auth_status` and `get_api_usage`, whose names point to authentication status and API usage. These five tools come with Twelve Data, a financial market data connector in the Claude marketplace.